# Design note: gaps to plan for in a Claude Code telemetry rollout

**Goal.** The platform team wants organization-wide visibility into Claude Code usage, costs, and tool activity. Claude Code supplies this through OpenTelemetry: time series metrics over the standard metrics protocol, events over the logs/events protocol, and distributed traces as an option. The plan takes metrics and events. Three things could leave holes in the data.

**A repository can disable a signal.** Each signal has an exporter selector, such as `OTEL_LOGS_EXPORTER` for events. A repository's Claude Code settings may set a selector to `none`, which turns that signal off. The repository's value has no such effect when the variable is already set by managed settings, by a `--settings` file, or by the environment from which Claude Code is started. Decision: set both `OTEL_METRICS_EXPORTER` and `OTEL_LOGS_EXPORTER` in managed settings, the administrator-controlled configuration for all users.

**Desktop sessions differ by kind.** Code tab sessions in the Claude Desktop app pick up managed OpenTelemetry settings from whichever sources reach that kind of Desktop session. Decision: list the kinds of Desktop session in use and confirm that our source of managed settings reaches each.

**`/status` answers a narrow question.** Starting with Claude Code v2.1.331, `/status` can show a **Telemetry** row containing the collector's host. The row exists only for terminal sessions whose collector comes from the Enterprise Admin Console, where it is set as **OTLP endpoint** under **Telemetry & updates**. When the row opens with `not sent to`, that session isn't exporting. Decision: use `/status` as the check for console-configured terminal sessions, and expect no row from sessions that get their collector another way.